**How to Check That You Can Use the Grafana Cloud Plugin with Claude**

The Grafana Cloud plugin in the Claude marketplace has prerequisites for the account, the terms, and the user's role. Work through these steps before selecting "Add to Claude" on its listing.

**Step 1: Confirm the account.** A Grafana Cloud account is required.

**Step 2: Ask about the terms.** The Grafana Assistant terms and conditions must be accepted, and the person who accepts them must be an administrator.

**Step 3: Check your role.** You need the role named Assistant Cloud MCP User. If you are an Editor or higher, you have it by default.

**Step 4: Skip the server setup.** The listing states that the plugin runs through one hosted MCP endpoint and needs no self-hosting, so you have no endpoint of your own to deploy.

**Step 5: Review the tools for your work.** Someone who mainly uses dashboards will find these names in the list:

- `get_dashboard_by_uid`
- `get_dashboard_summary`
- `get_dashboard_property`
- `get_dashboard_panel_queries`
- `create_folder`

For annotations, the listing names `create_annotation`, `get_annotations`, and `get_annotation_tags`. If your work also covers alerts, look for `alerting_manage_rules`, `alerting_manage_routing`, and `get_alert_group`.